Marisol founded a small language-learning app and handles the money side herself. She already works with Claude most days and wonders whether it could look into her billing account and make changes there, instead of only discussing figures that she pastes in.

Her account is with Paddle, and Paddle is listed as a plugin on the Claude marketplace at claude.com/marketplace/plugins/paddle. The listing sums up the plugin in one sentence: "Read your Paddle account data and take actions across pricing, billing, and integration workflows." That covers both halves of her question. By the listing's description, Claude can read the data in her account, and it can also act in three areas: pricing, billing, and integration workflows.

To start, Marisol opens the listing page and selects the "Add to Claude" link, which opens in a new tab.